Keeping a safety enforcement action confined to a single customer depends on Claude Platform knowing whose traffic is whose. Consider a gateway that forwards Claude API calls for many client companies under one organization. If the gateway registers each client and tags every call with that client's ID, an enforcement action can land on the client in question rather than on the gateway's whole organization. The same holds for platforms and for resellers of API access. The feature that provides this attribution is user profiles, whose IDs begin with `uprof_`.